Archiving the Claude Code workspace has an organization-wide effect on Claude Platform: it disables Claude Code sign-in through Console billing for everyone in the organization. This is the workspace Anthropic creates automatically when a member first signs in to Claude Code with a Claude Console account, and members who sign in later are added to it as well.